**Q: My browser driver extends `BetaAbstractBrowserToolset20260801`. I added a `browserState()` method override. Is that how I report the browser's state?**

No. In the Anthropic TypeScript SDK's beta browser toolset (`browser_toolset_20260801`), `browserState(ctx)` is the driver's report of the browser, and it is a required constructor option rather than an overridable method. Hand it to `super()`:

```ts
const tabs = () =>
  backend.tabs().map((t) => ({ tab_id: t.id, title: t.title, url: t.url, active: t.active }));
super({ ...options, browserState: () => ({ tabs: tabs(), state_changes: backend.drainChanges() }) });
```

Here `backend` is whatever reaches your browser. The SDK invokes the function after every call, including calls that failed or were refused. Any exception that escapes `browserState` stops the whole run, so catch failures inside it.